# Design note: running Code Review for Claude Code on GitHub Enterprise Cloud

**Context.** Code Review for Claude Code posts findings as inline comments on GitHub pull requests, and it reaches repositories through the Claude GitHub App. The feature requires a Team or Enterprise plan and is unavailable to organizations with zero data retention enabled. Two GitHub Enterprise Cloud configurations need attention during rollout: IP restrictions and managed accounts.

**IP restrictions.** When an organization restricts access by IP address, the Claude GitHub App may be unable to access its repositories. There are two ways to let it through.

- *Option A: inheritance.* Enable IP allow list inheritance for installed GitHub Apps in the GitHub enterprise settings. The Claude GitHub App registers its IP ranges, so turning on this setting grants access with no manual configuration.
- *Option B: manual entries.* Add the ranges to the GitHub allow list by hand, taking them from the published Anthropic API IP addresses. That same list is the reference for configuring other firewalls.

Option A removes the work of entering ranges. Option B suits an organization that prefers to add them itself.

**Managed accounts.** With Enterprise Managed Users (EMU), the person authorizing Claude should be signed in with their managed account and should have an active SSO session at that moment. The rollout plan needs no task for enterprise-level approval, because no separate step of that kind exists.